A podcast producer recorded a long guest interview over Zoom. He needs the timed transcript to mark quotes, the follow-up items, and a link to play it back, and the recording has a passcode.

`get_recording_resource`, on the main Zoom MCP server in the Zoom plugin (anthropics/knowledge-work-plugins), retrieves recording assets for one meeting under the verified scope `cloud_recording:read:content`. Its live schema lists output families such as transcript timelines, summaries, next steps and play URLs. The required `meetingId` is a meeting UUID or recording-capable identifier.

```json
{ "meetingId": "<meeting UUID>", "raw_passcode": "<plaintext passcode>" }
```

`raw_passcode` carries a plaintext passcode and `encode_passcode` an encoded one. He can also narrow the request with `types` (resource type selector), `clip_num` (clip or segment number) and `play_time` (playback position).